**`--webhook-public-address` (MCP Inspector)**

`--webhook-public-address` gives the MCP Inspector web client the public URL of a tunnel to its UI port, needed because an MCP server delivers Events webhooks only to a public `https` address. `MCP_WEBHOOK_PUBLIC_ADDRESS` and **Client Settings → Webhook receiver (Events)** set the same value. Start the tunnel with either command:

```bash
ngrok http 127.0.0.1:6274
cloudflared tunnel --url http://127.0.0.1:6274
```

The tunnel forwards the entire port. Keep its hostname out of `MCP_INSPECTOR_ALLOWED_HOSTS` and `ALLOWED_ORIGINS`, and avoid `--dev` while it runs.